Choosing a sequence for a contact means matching its name or steps to the hook behind the outreach and explaining the match to the seller. Some providers need a sending mailbox, which Claude is to ask for, while Zoom Engage defaults to sending as the seller. A disabled Sequences category ends the process, with a note that a workspace admin can allow it. The compose-outreach skill in the Common Room plugin gets the candidate list from `commonroom_list_action_destinations` with the action `enroll_in_sequence`.